**How to add a connector to Claude's enterprise search project and keep it working**

On Claude for Work (Team and Enterprise) plans, the enterprise search project ("Ask Your Org") starts with a guided onboarding flow that recommends a few connectors. A connector is an integration that lets Claude search one of your work tools. The recommended ones are not the only ones that you can use.

1. **Choose the connector.** You can add connectors that are available through Settings > Connectors. Custom connectors can be added as well, provided that your organization permits them.
2. **Authenticate with your own credentials.** Inside the project, Claude can access only data from connectors that you have individually added and authenticated to.
3. **Expect your existing permissions to apply.** Claude reaches only content that you are allowed to view in the original system, and only content that is potentially relevant to what you asked.
4. **Watch for a failure notice.** When a connector fails, the project tells you so with a notice and still searches your remaining connected tools.
5. **Reconnect the tool.** Return to Settings > Connectors and try connecting the failed tool again.
6. **Look at the organization level.** If a connected tool isn't working, check whether its connector was recently disabled for the organization.
7. **Escalate.** Contact an organization Owner if the problem continues after reconnecting.